**Which everyday things come along when I move my personal Claude account to a Team plan? I have a couple of enormous conversations too.**

Your chats move, along with the artifacts inside those chats, your uploaded files and attachments, and your instructions for Claude. Project sync configurations come too, meaning the record of which Drive folders and repositories a project syncs. This holds for both Team and Enterprise organizations. The enormous conversations are the ones to watch: chats that are too large to move stay behind. The last screen before you confirm tells you how many of those there are, and they don't hold up the rest, so your other chats still move.